With the tool runner, Anthropic's SDK runs a developer's tools and sends the results back to Claude automatically. It serves client tools on Claude Platform, the tools that execute in the developer's application. Without it, the developer writes the round trip by hand: a request, the execution of the call in Claude's `tool_use` block, and a further request that carries a `tool_result` block.